**Worked example: checking for an existing endpoint with the Treblle plugin for Claude**

Consider a developer whose organization has its APIs in Treblle and who has added the Treblle plugin from the Claude plugin marketplace. The developer has been asked to add a new endpoint and is about to start designing it. This example matches that situation to the parts of the plugin.

1. **Identify the moment.** The developer is about to add and design something. The plugin includes a component named api-discovery, and its description says to use it when the user is about to build, add, design or scaffold. The situation fits two of those verbs.

2. **Look for what is already there.** The stated job of api-discovery is to "Check Treblle for APIs and endpoints that already exist before building new ones". The check therefore belongs ahead of the design work, while the developer can still learn that a matching endpoint is in place.

3. **Widen the question if needed.** The same component is also described as a way to discover what APIs an organization already has. A developer who is unsure which API the new endpoint belongs to can ask that broader question.

4. **Know the limit of the access.** The plugin's access to Treblle is read-only. It covers the user's APIs and endpoints, along with requests, customers, incidents, specifications and governance reports, and it is for reading those records rather than altering them.

The plugin has one other included component, named Treblle, which runs on the developer's computer.